Marisol runs the build machines at a logistics company and has been asked to get Claude Code cloud sessions running on that hardware, because the team's toolchains already live there. She can install software on the servers, but the option hasn't been switched on for her organization, and she doesn't know whom to ask.

The feature she needs is Claude Code self-hosted environments, which run cloud sessions on infrastructure that the organization operates, using a runner process it deploys. Self-hosted environments are in public beta and are offered on the Team and Enterprise plans. Enabling them is a job for someone with the Owner role. That person opens the **Cloud environments** admin page at `claude.ai/admin-settings/cloud-environments` and turns on **Allow self-hosted environments**. Marisol's first step is therefore to confirm that the company is on Team or Enterprise and send an Owner that link.